The Compliance API Activity Feed receives Access Transparency events within 2 business days of the access they record. These events describe human views of covered content by Anthropic personnel, and they do not arrive in real time. SIEM (security information and event management) alerting and scheduled exports should use a lookback window that matches the 2 business days. The `accessed_at` timestamp on an event gives the time of the access, which can be earlier than the moment the event becomes visible.